**Turning Claude's click point into a 0-to-1 value**

Take a 1075×1520 scan that you shrank to 924×1307 for a standard-tier Claude model, and that Claude pads to 924×1316. To express a returned point as a fraction, divide x by 924 and y by 1307, the size you uploaded. Dividing by 1075 and 1520, or by the padded 1316, gives wrong results. The point itself should come from an explicit request such as "Return the click point for the Submit button as `[x, y]` in pixel coordinates." Those pixel coordinates also work unchanged on the uploaded image.